On Rafael's work laptop, Claude Code reaches the internet through the company proxy. Requests to one internal host fail because the proxy cannot reach it. His workaround is to unset the proxy, do the internal task, and set it again.

The `NO_PROXY` environment variable removes that juggling. It gives Claude Code a list of domains and IPs to which requests are issued directly, bypassing the proxy. `HTTP_PROXY` and `HTTPS_PROXY`, which specify the proxy servers for network connections, can stay as they are.

In Windows PowerShell:

```powershell
$env:NO_PROXY = "tools.internal.example.com"
claude
```

On macOS, Linux, or WSL, the equivalent line is `export NO_PROXY="tools.internal.example.com"`. A shell variable lasts for that terminal session. To have it apply every time `claude` runs, Rafael can add it under the `env` key in a `settings.json` file.